**Limiting how long Claude thinks before answering**

*Q: I've been setting `MAX_THINKING_TOKENS` for ages and assumed it's the one way to control thinking in Claude Code, on any model. A coworker says that's wrong. Who's right?*

A: Your coworker. Extended thinking is the step-by-step reasoning the model does before it responds, and Claude Code gives you two controls over it. One is the effort level, a setting where higher values bring more thinking tokens and lower values are faster and cheaper; it is supported on Fable models, Opus 4.6 and later, Sonnet 4.6 and later, and Haiku 5.5. The other is `MAX_THINKING_TOKENS`, which caps thinking tokens on models that have a fixed thinking budget. That condition matters: the cap is for fixed-budget models and isn't a universal control.